# A chat between two colleagues about a blocked renewal

An attestation on the Security posture page in claude.ai is a value that a member saves on a control, and it can carry a comment and an end date.

**Marcus:** I clicked **Attest** to renew and got "This control's attestation has a comment that this page no longer shows for your organization." Nothing warned me beforehand.

**Lena:** It wouldn't. That message only appears once you click **Attest** in the dialog box. Contact our Anthropic account team before doing anything else.

**Marcus:** What comment? I don't see one.

**Lena:** Data-handling settings stop some organizations from saving comments. A comment written before the settings applied is still stored with its attestation, but the page hides it. None of us can read it on the page, in the downloaded report, or through the Compliance API.

**Marcus:** You're an Owner. Can you try the save?

**Lena:** No. The refusal can hit every member who can attest, Owners too, and reloading doesn't lift it. The bigger danger is that the page sometimes accepts the save, which can delete the comment without ever displaying it.

**Marcus:** Then I'll clear the attestation and start over.

**Lena:** Clearing does end this refusal. It also destroys the hidden comment for good and ends the attestation while it is still in effect. That is why the account team comes first.

**Marcus:** The end date is Friday.

**Lena:** Your refused renewal left that date where it was, so the attestation ends on Friday even if we are still waiting for a reply. Anthropic goes on storing the attestation and its comment afterward. The refusal will not lift just because Friday came.